**Which proposal set the JSON Schema version for MCP?**

The decision that schemas embedded in Model Context Protocol (MCP) messages use JSON Schema 2020-12 unless they say otherwise comes from a proposal that Ola Hungerford authored, dated 2025-10-06. That proposal is SEP-1613, whose type is Standards Track and whose status is Final. A developer checking what MCP requires today should read the current specification and its changelog, because SEP-1613 records only the accepted design and is not updated when the protocol changes later.